A developer running a contract-summarizing tool keeps a spreadsheet of support emails to Anthropic, hoping it will tell her whether a person there has ever looked at her prompts. The spreadsheet only lists what she asked about, so it answers nothing.

Claude Platform has a feature for this called Access Transparency. It gives an organization a record whenever someone at Anthropic views its data. Each record shows up as an `anthropic_access` event in the organization's Activity Feed, which is part of the Compliance API. In place of the spreadsheet, she reads the feed and looks for events of that type.

Two conditions apply. Records exist only where Access Transparency is on, either for the workspace or for the whole organization, and the feature does not cover every piece of data an organization has.